**Q: My long jobs sometimes run out the server's clock. Is an error the only possible ending?**

No. In the Claude API's beta Messages API (`POST /v1/messages`), a request still running at `server_timeout_minutes` (15 to 60, default 60) normally ends in a `timeout_error`. With `resumption` enabled, which pauses the turn at a limit, it ends with `stop_reason: "server_timeout"` instead:

```json
{
  "server_timeout_minutes": 30,
  "resumption": {"type": "enabled"}
}
```

Keep your error handling, because there are two exceptions. The request still ends in a `timeout_error` if it has no new output or if the server cannot stop it cleanly. On your side, a client that enables `resumption` can set its own timeout to the same value, which is 30 minutes in this example.